The `matcher` field of a Claude Code hook selects the tools that the hook applies to, and its value must be a single string. To cover several tools, join their names with `|` inside that string:

```json
"matcher": "Edit|Write"
```

A JSON array in this field is invalid, and the hook never fires. Claude Code lists the entry as an invalid setting at the start of an interactive session and in `claude doctor`. When the array sits under `PreToolUse`, `PermissionRequest`, or `PreSkillShellCommand`, none of the other hooks in that file load either.